Thinking carries no rate of its own on the Claude API. The feature lets Claude reason through a problem before answering, and its tokens fall under the model's regular prices. Tokens spent on new thinking are billed as output tokens, including when the response doesn't show that thinking. Thinking blocks from earlier turns that stay in the context are billed as input tokens. A cost estimate therefore uses only the model's input price and output price.